`auto-disabled after sustained delivery failures` is the `disabled_reason` given to a Managed Agents webhook endpoint whose deliveries fail continuously for a sustained period. The trigger is duration, not a count of failed deliveries. A single `2xx` response resets the window, which means that one flaky event cannot disable the endpoint. The Console lets you reverse the disable.